**I'm moving a Claude Opus 4.5 workload to Amazon Bedrock. I assume I just reuse `claude-opus-4-5-20251101` from the Claude API?**

That string is the Claude API model ID, and Amazon Bedrock has its own format. There, Claude Opus 4.5 is identified as:

```
global.anthropic.claude-opus-4-5-20251101-v1:0
```

The Bedrock-style ID adds the prefix `global.anthropic.` and the suffix `-v1:0` around the dated name. As for where to send requests, Bedrock serves Claude Opus 4.5 on the `bedrock-runtime` endpoint, which means the InvokeModel and Converse APIs. If you are setting this up fresh, note that Claude Opus 4.5 is a deprecated model on the Claude API and that Claude Opus 5.6 is the recommended replacement.